**Q: Where does Anthropic's big sample plugin put its hook scripts? Mine are a mess and I'd like a pattern to look at.**

The sample is enterprise-devops, the advanced example in the plugin-structure skill of the plugin-dev plugin for Claude Code (anthropics/claude-plugins-official). It keeps the hook configuration in `hooks/hooks.json`, which the manifest references as `"hooks": "./hooks/hooks.json"`. The shell scripts go under `hooks/scripts/`, sorted by purpose into three folders. `security/` holds scan-secrets.sh, validate-permissions.sh and audit-changes.sh. `quality/` holds check-config.sh and verify-tests.sh. `workflow/` holds notify-team.sh and update-status.sh. The configuration file therefore stays at the top of `hooks/`, with the scripts nested beneath it.